**`is_de_fdr_0.05` and `lfc_mean` in scVI differential expression results**

`is_de_fdr_0.05` and `lfc_mean` are two columns of the results that scVI's `model.differential_expression` returns. The scRNA-seq integration reference in the scvi-tools skill (Anthropic's bio-research plugin) uses them together to filter for significant genes. A row is kept only when `is_de_fdr_0.05` is True and the absolute value of `lfc_mean` is greater than 1. The example then prints the first 20 filtered rows.

```python
de_sig = de_results[
    (de_results["is_de_fdr_0.05"] == True) &
    (abs(de_results["lfc_mean"]) > 1)
]

print(de_sig.head(20))
```